The model picker in Yusuf's internal Java app is driven by a spreadsheet. Someone updates it by hand with each model's stage of life and whether it can search the web or run code, and it is usually out of date.

The `/v1/models` endpoint lists models, and version 2.69.0 of the Anthropic Java SDK (2026-10-07) extended what the SDK exposes about them. The release added lifecycle stage fields and a filter on `/v1/models`. It added a `line` field to model objects. Model capabilities gained web search and code execution support, and `disabled` joined the thinking types listed in those capabilities.

With 2.69.0 or later, Yusuf can build the picker from the model list itself: filter by lifecycle stage, then check each model's capabilities before showing a web search or code execution option.